Pre-warming, a longer cache duration and keep-alives are three prompt-caching levers on the Claude API. They address one specific latency problem: the first request that arrives after a quiet spell is slow. Each of the three is billed. They bring no gain to a workload with steady traffic, and none to one whose cached prefix (the leading part of the prompt that is cached) is short.